Only documents an authenticated user is already permissioned to see in the platform fall within the scope of any MCP tool call. That is the claim made on the Claude marketplace for a connector whose AI capabilities, the listing explains, are built natively into DealCentre rather than added as a separate integration. The connector is Intralinks DealCentre AI.